`workspace_id` and `workspace_uuid` both point to the workspace that owns the accessed content on an `anthropic_access` event, Access Transparency's record of a view by Anthropic personnel, yet they handle the empty case differently. `workspace_id` is a string or null. `workspace_uuid` is present when the access was scoped to a workspace and absent otherwise. The owning organization has its own pair: `organization_id` in tagged ID format (`org_...`) and `organization_uuid` in UUID format.